A furniture retailer's assembly-instructions helper runs on the Claude API and is scored against 1,200 saved questions. Its developer wants to know whether those questions are any good, and reading them one by one would take weeks.

Anthropic's eval health checklist handles this with three tiers of different reach. An eval's harness (the scaffolding that runs the cases) and grader (the scoring) are code that can be read end to end, but a case set of hundreds of items cannot be.

- **Tier 1** is a short script that covers every case.
- **Tier 2** is a close read of a sample of twenty to fifty cases.
- **Tier 3** is an LLM auditor that makes one isolated model call per case, intended for sets beyond a few hundred items.

At 1,200 cases all three apply. Tier 3 costs roughly one cheap-model call per case, so that spend is agreed before it runs.